On a typical day, Lena, a tech lead, has a migration, a flaky test investigation and a documentation rewrite going at once in Claude Code. She keeps a sticky note that matches long IDs to tasks, and it is always out of date.

Session names replace the note. A descriptive name makes a Claude Code session (a saved conversation) findable in the session picker and resumable by name, which matters most when several tasks run in parallel. Lena can set one at startup and return to it later:

```bash
claude -n db-migration
claude --resume db-migration
```

From inside another session, `/resume db-migration` switches to it. Those two resume forms apply to sessions named through a CLI route or from claude.ai. A desktop-app session is the exception: it resumes in the desktop app.